"You are a legal analyst known for highly accurate and detailed summaries of legal documents." That sentence is the role given to `claude-sonnet-5-5` when it summarizes a sample sublease agreement in the Claude Cookbook guide "Summarization with Claude". It is not part of the user prompt in `messages`. The Python code hands it to `client.messages.create` as its own argument, the `system` parameter:

```python
system="You are a legal analyst known for highly accurate and detailed summaries of legal documents.",
```